**Q: How powerful is the gateway client certificate in the openshell-policy quickstart, and who ends up with a copy?**

Whoever holds the NVIDIA OpenShell gateway's client certificate can manage every sandbox and approve any rule. It is one of two credentials that Anthropic's openshell-policy quickstart adds to the three used by the `../openshell` demo.

Three services use it: the dispatcher, the reviewer and the audit collector. One more recipient is easy to miss. When gateway TLS is on, OpenShell's Docker driver hands that same certificate to the supervisor container of each sandbox. The agent's own container cannot read the supervisor container, so the certificate is not readable from where the agent runs.